**`CLAUDE_CODE_MCP_STARTUP_WAIT_MS` (Claude Code environment variable)**

`CLAUDE_CODE_MCP_STARTUP_WAIT_MS` sets how long, in milliseconds, the first turn of a non-interactive Claude Code session waits for MCP servers that are still connecting. It takes the place of the default first-turn wait. In a self-hosted environment, it changes only how long the wait lasts. Some servers keep a wait of their own regardless of the value, and `0` skips the wait for every other server. Claude Code v2.1.274 or later is required.

```bash
export CLAUDE_CODE_MCP_STARTUP_WAIT_MS="10000"
```